Ruth runs the IT help desk at a shipping company. In one morning she gets three tickets from developers using Claude Code, Anthropic's agentic coding tool: one can't connect since the company renewed its certificate authority, one has run out of the team's shared allowance, and one was turned away after signing in.

Claude Code 2.1.326 rewrote the message behind each ticket. The `CERT_SIGNATURE_FAILURE` connection error now names a possible cause after a CA renewal and says what IT can change, which gives Ruth a place to begin. When a team's pooled group budget is used up, the message now says when the budget resets. And when the API refuses a Console sign-in, the error now says to run `/login` instead of pointing to an admin setting, so the third developer's next step is typing `/login` in the terminal.